**I'm writing one handler for the identity-related events in the Claude Compliance API. Which fields can I count on across all of them?**

The activity objects that `GET /v1/compliance/activities` returns for directory sync, discoverability, domains, SSO enforcement, SSO routing and Microsoft Entra tenant linking share these fields:

- `type`: optional, defaulting to the activity's name, such as `org_domain_verified`.
- `actor`: required, and one of `APIActor`, `UserActor`, `UnauthenticatedUserActor` or 9 more actor types.
- `id` and `created_at`: optional strings.
- `organization_id` and `organization_uuid`: optional strings that can be null.

Of these, only `actor` is required, so your handler should tolerate the others being absent. Fields such as `domain` or `entra_tenant_id` belong to particular activity types.